**`isTable` in the run1-toml translations**

`isTable` decides whether the TypeScript port of toml 0.10.2's encoder treats a value as a table. Row 11 of the run1-toml difference report (Anthropic's code-migration-kit-with-claude-code) compared two definitions. Translation B, the scratch baseline, used a prototype check:

```ts
proto === Object.prototype || null
```

Under it, class instances are leaf values and get stringified, as in Python. Translation A, the rulebook-guided port, counted any object that is not an array, null, a tz class or `CommentValue` as a table, so it recursed into arbitrary class instances. The verdict was "native right", meaning B's independent answer won.